Raw archiving for compliance and ordinary recording are separate features in the Zoom Meeting SDK, with separate getters. Archiving comes from `GetMeetingRawArchivingController()`, which returns `IMeetingRawArchivingController`, while control of local and cloud recording comes from `GetMeetingRecordingController()`, which returns `IMeetingRecordingController`. Sending chat messages and transferring files during a meeting is a third domain, served by `GetMeetingChatController()` and `IMeetingChatController`. None of them is limited to Windows, according to the singleton hierarchy guide in the Zoom plugin (anthropics/knowledge-work-plugins).